**Fixing an `ultrathink` that isn't rainbow-colored**

`ultrathink` shows in rainbow colors in Claude Code when it can raise a turn to `xhigh` effort. If it stays plain when you start a new turn, try one of these:

- Retype it outside quotes, brackets, a path, or a command, in a prompt not starting with `/`.
- Unset `CLAUDE_CODE_EFFORT_LEVEL` if it is below `xhigh`, or raise your own `maxEffortLevel` to `xhigh` or above.
- Ask an organization admin to raise the organization's effort limit.
- Run `/model` and choose Opus 5.5 or later, Sonnet 5.5 or later, Haiku 5.5, or Fable 5.1 or later.